# Handoffs and Delegation: Two Models of Multi-Agent Control

Frameworks that let several agents cooperate must decide who holds the conversation after a specialist is called. The OpenAI Agents SDK and the Claude Agent SDK answer differently.

In the OpenAI Agents SDK, `handoffs=[specialist]` exposes a tool named `transfer_to_specialist`. Once that tool is called, the specialist takes over the conversation and the first agent is done. The Claude Agent SDK uses delegation instead. A main agent, called the orchestrator, passes work to a subagent through the `Agent` tool, receives the results, and remains in control.

Migrating handoffs in Python therefore means turning each specialist into a subagent. The class for this is `AgentDefinition`, which takes a `description` of what the subagent does and when to use it, a `prompt` holding its instructions, and a `tools` list.

```python
from claude_agent_sdk import AgentDefinition

approver = AgentDefinition(
    description="Approves expenses under policy limits. Use for any submission where the amount is at or under the limit returned by check_policy.",
    prompt="You approve expense submissions that are within policy. Confirm the amount and category, and remind the submitter if a receipt is required.",
    tools=["mcp__expense__check_policy"],
)
```

Subagents are then registered by name through `ClaudeAgentOptions(agents={...})`. With a second definition called `escalator` for over-limit expenses, the argument reads `agents={"approver": approver, "escalator": escalator}`.

How much the change of model matters depends on the application. A pure router, where a triage agent sends each request to a specialist, differs little between the two SDKs. The gap is larger when correctness depends on "agent B takes over and agent A never runs again", because a Claude Agent SDK orchestrator keeps control after it delegates. For such an application, consider a thin Python dispatcher that chooses the agent in ordinary code rather than leaving the routing decision to an LLM.